The calls to move out of a `limited` cloud sandbox in Claude Managed Agents (beta) fall into two groups: those made with another organization's key, and those that fail with a key from any organization. Both groups leave even if they still work. Replacing the other organization's key with an API key or access token from the session's organization (the one running the session) is not a fix. Sandbox calls made with such a credential are outside the agent's tool settings, approvals and budget.